**In-app AWS sign-in (`inferenceBedrockSso*`)**

In-app AWS sign-in is an authentication approach for Claude Desktop on 3P with Amazon Bedrock, set up through the configuration keys whose names begin with `inferenceBedrockSso`. Each user signs in through AWS IAM Identity Center from inside the app. The AWS CLI is not required, and there is no other per-device prerequisite. CloudTrail receives per-user identity. The approach is meant for a broad rollout to people who have no AWS tooling.